**Q: A test really fails after verification. It isn't my machine, it isn't an intended difference, and it isn't an untested P0 rule. Which command fixes it?**

In the Code Modernization plugin for Claude Code, `/code-modernization:modernize-verify` sends any other failing test or difference back to a build command. The general route is transform, with the system name and the module:

```
/code-modernization:modernize-transform $system <module>
```

For a same-stack uplift, whose working copy is `modernized/$system-uplifted/`, the command takes only the system name:

```
/code-modernization:modernize-uplift $system
```

During verification Claude does not patch the problem in place, because it is told never to hand-edit the built code, the tests, an output or a result to improve a verdict.